When instructions or skills that work in Claude Code on your machine are missing after you start work at claude.ai/code or with `claude --cloud`, check whether they were ever committed. Those surfaces start a Claude Code cloud session, which runs in a cloud environment instead of on your computer and works from a new clone of the repository each time. Committing your configuration to the repository is the general way to get it into the session, since the clone then includes it.